**`/advisor off` and `CLAUDE_CODE_DISABLE_ADVISOR_TOOL` in Claude Code**

`/advisor off` stops Claude Code from using the advisor, the deprecated tool through which Claude consults a second model. Choosing **No advisor** in the `/advisor` picker does the same.

```
/advisor off
```

`CLAUDE_CODE_DISABLE_ADVISOR_TOOL=1` goes further and disables the tool entirely. With it set, the `/advisor` command becomes unavailable, any configured `advisorModel` is ignored, and the `--advisor` flag is accepted but has no effect.